**Q: A Claude Code permission warning points at `claude-settings-<hash>.json`, but that file doesn't exist on my disk. What am I meant to edit?**

That path stands for an inline `--settings` value, so fix the JSON you pass to that flag. The full "is not matched by file permission checks" warning names the rule, the replacement to write, and, in parentheses, where the rule came from:

```text
Permission deny rule (.claude/settings.json): Write(docs/**) is not matched by file permission checks — only Edit(path) rules are. Use Edit(docs/**) instead (Edit rules cover all file-editing tools).
```

The parentheses hold a settings file path, as above, or the flag itself for `--allowed-tools` and `--disallowed-tools`. If they read `managed policy settings`, forward the warning to whoever maintains your managed settings, since you can't clear it yourself.